**The Research Desk: supporting components**

"The Research Desk", the Code with Claude workshop in Anthropic's `anthropics/cwc-workshops` repository that builds an SEC-filings research desk on Claude Managed Agents, includes five components alongside its head-of-research agent and analyst sessions. They are sub-agent specialists, an edgartools Skill, outcome-graded scorecards, a shared memory store, and a weekly memo deployment.